**Getting a warning before Claude Enterprise spend limits are hit**

*I don't want to find out we've maxed out only after someone complains they can't use Claude. Does the Enterprise plan give any heads-up?*

It does, through spend limit notifications. Claude Enterprise sends alerts when individual users or the organization as a whole approach the spending thresholds that have been configured.

The warning is useful because reaching a spend limit stops usage on both self-serve and sales-assisted plans. An alert gives an Owner, Primary Owner, or custom role with the Billing permission set to "Can manage" the chance to review the limit in Organization settings > Usage and raise it before anyone is locked out.